To tie a Claude Platform user profile, the record for one end customer, back to your customer database, put your stable customer identifier on it, such as `cust-8f2a1c`. The value is allowed to repeat across profiles. To record a location, give the country of the end customer, since your own country is not what the field is for. The identifier goes in `reference_id` and the location in `country`, both nested under `external_user_details`.